The job of a prefill is to fix the first words of a Claude Messages API response. The developer writes those words in an `assistant` message, places that message at the end of `messages`, and the model picks up where the text stops. Typical uses are starting the answer in a fixed format and skipping a preamble. This works on Claude 4.5 and earlier models that aren't retired on the platform in use, such as Claude Opus 4.5 (deprecated on Anthropic-operated platforms). All other models return a 400 error.

```json
{"role": "assistant", "content": "The answer is ("}
```